`GetYBuffer()`, `GetUBuffer()` and `GetVBuffer()` return the three planes of a YUV420 (I420) video frame in the Zoom Meeting SDK for Linux. In the recording-bot pattern of the Zoom plugin's Meeting SDK Linux guide, each frame goes to file as those planes back to back: the Y plane takes `width * height` bytes, while U and V take `(width/2) * (height/2)` bytes apiece. The dimensions are read from `GetStreamWidth()` and `GetStreamHeight()`.

```cpp
int width = data->GetStreamWidth();
int height = data->GetStreamHeight();

// YUV420 format: Y + U + V planes (contiguous)
videoFile.write(data->GetYBuffer(), width * height);
videoFile.write(data->GetUBuffer(), (width/2) * (height/2));
videoFile.write(data->GetVBuffer(), (width/2) * (height/2));
```